**A long-running branch blocked at merge time**

For three months, Yuki and two colleagues built a redesign on one branch, and it now holds 310 commits. GitHub lists their check as **Action required** with the title **Too many commits to tell who wrote it**.

The message comes from Claude Approvals. It appears under an enforced policy when a pull request has more than 250 commits and a set of approvers excludes authors with `"!pr/authors"`, the item that keeps the pull request's known authors from counting. Their rule does that:

```yaml
seats: [{ count: 1, from: [humans, "!pr/authors"] }]
```

To clear the **Claude Approvals** check's complaint, an author, Yuki or one of her colleagues, squashes the pull request to 250 commits or fewer and force-pushes.